"How much space goes around this card, and what does it look like on a narrower screen?" Dmitri, a front-end developer at a travel booking site, sends questions like this to his designer several times a day.

Those answers belong in the visual specifications of a handoff, as laid out by the `design-handoff` skill in the design plugin of Anthropic's anthropics/knowledge-work-plugins repository. The skill has Claude produce handoff specs for developers from a design, and it lists four items under visual specifications:

- Exact measurements: padding, margins and widths
- Design token references for colors, typography and spacing, meaning names such as `spacing-md`
- Responsive breakpoints and behavior
- Component variants and states

If Dmitri's designer runs `/design-handoff` with the Figma URL or a description, the card's spacing comes under measurements and the narrow screen under responsive behavior.